Pagination on the Claude Enterprise Spend Limits API uses an opaque cursor, a position marker that carries no meaning for the client to interpret. The Usage and Cost Analytics API paginates the same way. A single page may not include every member, so set `limit` explicitly and work through all pages when the goal is organization-wide coverage. This Python SDK call sets the limit while listing pending increase requests:

```python
client = anthropic.Anthropic()

increase_requests = client.beta.organization.spend_limits.increase_requests.list(
    status=["pending"], limit=100
)
```